**Fail rather than wait for input**

When Claude Desktop on 3P sees its credential helper (the program that supplies the inference token) exit non-zero, it counts a refresh failure and shows the user. That is the intended result when a cached token or refresh-token grant doesn't work and the run is `mid-session-refresh`, `scheduled-task`, `setup-test` or `background`; stalling on a prompt is the behavior to avoid. Those four values, everything except `interactive`, call for the silent path and come from `CLAUDE_HELPER_CONTEXT`.